**Work items and the environment worker**

A work item is a unit of work in a self-hosted environment, represented in the beta Claude API by the `BetaSelfHostedWork` object. Work items are queued on two occasions: when a session is created, and when a long-dormant session receives new messages. The environment worker polls for this work and executes it in a self-hosted sandbox.